A coding bootcamp student, Joy, watched a classmate attach a repository to a Claude conversation. When she clicked **+** in her own chat, the entry her classmate had used wasn't in the menu.

The missing entry is **Add from GitHub**, part of Claude's GitHub integration. A chat's **+** menu lists it only once the user's GitHub account is connected to Claude. Joy's Free plan is not the obstacle, since every plan includes the integration.

The fix has three steps:

1. Go to https://claude.ai/customize/connectors/integration-github.
2. Select **Connect** or **Add**, whichever the page shows for GitHub.
3. Return to the chat and open the **+** menu again.

Someone on a Team or Enterprise plan has an extra condition: connecting works only while the organization has GitHub turned on.